**`No such file or directory` for a Claude Code hook script**

The shell message `No such file or directory`, shown for your hook script's path, tells you that the hook didn't run at all:

```text
/bin/sh: /path/to/hook.sh: No such file or directory
```

Check the script path in the hook's configuration. Because a hook that never starts enforces nothing, watch for the `hook failed` notice the first time a policy hook runs. Setting `onFailure: "block"` makes Claude Code block the action when the hook can't start; the field requires Claude Code v2.1.295 or later.